**Q: What's the bare minimum for defining my own tool in the Claude beta Messages API?**

A custom tool (`BetaTool`) needs two fields: `name` and `input_schema`. The `name` is 1 to 128 characters matching `^[a-zA-Z0-9_-]{1,128}$`, so letters, digits, underscores and hyphens only. It is how the model calls the tool and how the tool appears in `tool_use` blocks.

The `input_schema` is a JSON schema defining the shape of the `input` that your tool accepts. It must have `type: "object"`, while `properties` and `required` are optional.

```json
{
  "name": "get_weather",
  "input_schema": {
    "type": "object",
    "properties": {"city": {"type": "string"}},
    "required": ["city"]
  }
}
```

The tool's own `type` field is optional and can be `"custom"` or null.